**`claude-haiku-4-5-20251001` as the Claude 1 replacement**

`claude-haiku-4-5-20251001` is the model that Anthropic recommends in place of the retired Claude 1 models. The recommendation covers the whole family: `claude-1.0`, `claude-1.1`, `claude-1.2` and `claude-1.3` each map to this same ID. Claude 1 was retired on November 6, 2024, which means requests to it fail, so a Claude API application built on any of those versions needs an available model to keep working.